**Citations on Google Cloud**

Claude Models on Google Cloud comes in two offerings, one Anthropic managed and one Google managed, and citations work in both. Citations are the references that Claude returns to the exact passages of a supplied document that support its response. In either offering, the feature is reached through the Messages API, is available with all models, and has stable status.